`budget.limit.max_list_cost.amount` is a read-only String in the `anthropic_beta_deployment` data source of the Anthropic Terraform provider (public beta). It gives a session's maximum list cost in minor units of the currency, which means cents for USD, written as an integer decimal string with no leading zeros. "2500" is $25.00 and "50" is fifty cents. The value is a string rather than a number so that no float rounding is ever applied.

```hcl
output "cap_in_cents" {
  value = data.anthropic_beta_deployment.example.budget.limit.max_list_cost.amount
}
```